**How often Claude Code sends telemetry**

By default, Claude Code exports metrics every 60 seconds and logs every 5 seconds over OpenTelemetry. Someone testing a new collector can shorten the wait by lowering these periods, then restore them for production. The periods are written in milliseconds: the metrics one lives in `OTEL_METRIC_EXPORT_INTERVAL` (default 60000) and the logs one in `OTEL_LOGS_EXPORT_INTERVAL` (default 5000).

```bash
export OTEL_METRIC_EXPORT_INTERVAL=5000
export OTEL_LOGS_EXPORT_INTERVAL=1000
```